Claude Haiku 5.5 is a model on Claude Platform built for work that arrives in high volume and is sensitive to latency. The kinds of tasks it targets include classification, routing, extraction, and subagent tasks. It supports adaptive thinking (the model determines when and how much to think) together with the `effort` parameter, which lets a developer trade response quality against speed and cost on such workloads.